Before a mounted repository's token can be rotated in Claude Managed Agents (beta), the PHP application needs that repository's resource ID. Assuming it sits in the first position fails when something else comes first, such as a `memory_store` entry, which carries no id. Looping over the session's resources and skipping those entries shows each remaining ID with its type. The entries come from the `data` array of `$client->beta->sessions->resources->list($session->id)`.

```php
$listed = $client->beta->sessions->resources->list($session->id);
foreach ($listed->data as $entry) {
    if ($entry->type === 'memory_store') continue; // has no id
    echo "{$entry->id} {$entry->type}\n";
}
```